**We're rolling out Claude Code to twenty engineers on Console accounts. Should I set up a workspace and add everyone first?**

No setup of that kind is needed. The first time a member of your organization signs in to Claude Code with their Claude Console account, Anthropic automatically creates a workspace named Claude Code and adds that member to it. The other nineteen are added the same way as each one signs in. This workspace keeps Claude Code traffic separate from your other API workloads.

Tell your fellow admins to leave it in place once it appears. Archiving the Claude Code workspace disables Claude Code sign-in through Console billing for the whole organization.